**Surely the newer Claude Mythos 5.2 reaches more clouds than Claude Mythos 5.1 for preserved thinking after compaction?**

The two have identical coverage. Claude Mythos 5.2 and Claude Mythos 5.1 both support compaction and preserved thinking only on the Claude API, Claude Models on Google Cloud (Google managed) and Microsoft Foundry (hosted on Anthropic). Neither is listed for it on Amazon Bedrock, Claude Platform on AWS or Microsoft Foundry (hosted on Azure). The feature is in beta: the Messages API writes a summary of older messages, and the thinking blocks in the turns you keep can stay valid. On the three supported platforms, send the beta header `compact-2026-09-04` with either Mythos model.